The workflow reprint in the knowledge-wiki quickstart's "Check what ran" step is the lead agent's own account of the dynamic workflow it wrote for the wiki build. The notebook, in anthropics/claude-quickstarts under `managed-agents/knowledge-wiki`, obtains it by asking the lead agent after the run, then sets it beside the Claude Managed Agents platform's records. The two do not carry equal weight: where the reprint and the records disagree, the records win.